**How many peers does the financial-analysis plugin's DCF command look at, and what data does it collect on them?**

Four to six. In the comparable company step of the discounted cash flow (DCF) command, part of the financial-analysis plugin in anthropics/financial-services, Claude is told to use the `comps-analysis` skill to identify 4-6 comparable public companies. For those companies it pulls two kinds of data. The operating metrics are revenue, EBITDA, margins and growth. The valuation multiples are EV/Revenue, EV/EBITDA and P/E, where EV is enterprise value and P/E is price to earnings. Claude then calculates a statistical summary of the group, made up of the median and the 25th and 75th percentiles.